**I believe Rockhopper MCP has its own tools for finding files and enrolling them, not only for working with history and reviews. Is that correct?**

That's correct. The tool list for Rockhopper MCP in the Claude marketplace includes five tools for finding and enrolling files: `list_files`, `search_files`, `search_drive_files`, `list_unenrolled_files` and `enroll_file`. Enrollment matters because Rockhopper MCP works on files enrolled in your Rockhopper workspace, which can come from Microsoft OneDrive, SharePoint or Google Drive. For files that are enrolled, the AI assistant can search by name, comment text or version notes, and then cite the version, change or comment that it draws from.